The `model-check` command in the Claude Cookbooks repository (anthropics/claude-cookbooks) declares its permitted tools in the front matter of `.claude/commands/model-check.md`. The `allowed-tools` field lists three Bash patterns, all for `gh`, the GitHub CLI:

```yaml
allowed-tools: Bash(gh pr comment:*),Bash(gh pr diff:*),Bash(gh pr view:*)
```

Each pattern covers one pull request subcommand: `gh pr comment`, `gh pr diff` and `gh pr view`.